Learn with Coursera, a plugin listed in the Claude plugin marketplace, continues its work after it has delivered content from Coursera's catalog. Once the user has received a course, project, video or roleplay session, the plugin maps a personalized learning path forward. That path is based on two things about the user: their professional context and their goals.